Anthropic's article "How to scale agentic coding across your engineering organization" recommends giving specific feedback on what an agentic coding tool such as Claude Code produces. It compares two responses to the same output. "The error handling is too generic—add specific validation for email format and password length" guides improvement better than "fix the validation." The detailed version states what is wrong and which checks should be added.